An e-commerce team has Claude create catalog entries through two tools. Both are set up for live delivery of their arguments, but only one trickles in. The other, defined as a strict tool, shows big chunks or nothing until the call is nearly over. A developer spends an afternoon hunting for a configuration mistake.

There may be none. Fine-grained tool streaming on the Claude API, enabled by setting `eager_input_streaming` to `true` on a user-defined tool in a streaming request, normally delivers input fragments as Claude writes them. A strict tool's input, however, can arrive in larger parts or all at once at the end of the call, and this happens even with fine-grained streaming on.

The catalog interface should therefore accept any fragment size for the strict tool. It accumulates whatever arrives, avoids depending on steady progress for that call, and runs the tool only when the stop reason is `tool_use`.